Seven scope families, meaning named permissions, were advertised for access through Zoom's main MCP server. One begins with `ai_companion` (`ai_companion:read:search`), two with `meeting` (`meeting:read:assets` and `meeting:read:search`), two with `cloud_recording` (`cloud_recording:read:content` and `cloud_recording:read:list_user_recordings`) and two with `docs` (`docs:write:import` and `docs:read:export`). The Zoom plugin's tool reference reports that this list came from the protected-resource metadata of the main Zoom MCP server.